**Accounts that appear when people first sign in**

A university department's systems administrator, Hélène, has single sign-on (SSO) configured for her Claude organization. She still creates an invitation for every researcher, and she wants accounts to exist only once someone actually shows up.

Just-in-time (JIT) provisioning does this for organizations with SSO. Members who are assigned to the Anthropic app in the Identity Provider have their accounts created automatically the first time they log in.

The seat they receive depends on the plan. On plans with multiple seat types, a user gets the highest-available seat type at first login. On single-seat Enterprise plans, a user is automatically assigned the Enterprise seat. If an occasional user ends up on a higher seat type than intended, Admins and above can manually reassign seat types afterward in Organization settings > Members. An Owner or Primary Owner must ensure that seats are available beforehand.